# How to handle a 402 billing error when the SDK has no class for it

The Claude API returns 402 with the type `billing_error` when billing or payment information has a problem. The Anthropic Java and PHP SDKs define no exception for that status. The method is to catch the broad error that covers every error response and then compare the status yourself. It works for any other status that lacks a class.

**Java.** Catch `AnthropicServiceException` from `com.anthropic.errors`.

```java
try {
    // Claude API call
} catch (AnthropicServiceException e) {
    if (e.statusCode() == 402) {
        // check payment details in the Claude Console
    }
}
```

If you also log `errorCode()` or `type()`, remember that each returns an `Optional`.

**PHP.** Catch `APIStatusException` from `Anthropic\Core\Exceptions` and compare its `status`. The same class receives error events from streams. A client timeout or a connection failure before a response arrives goes to `APIConnectionException`. `APIException` is wider than both, though it misses a dropped stream.

**Go.** Comparing is the normal style here, because `*anthropic.Error` is the SDK's only error type.

```go
var apierr *anthropic.Error
if errors.As(err, &apierr) && apierr.StatusCode == 402 {
	// billing problem
}
```

A 429 check has the same shape, `apierr.StatusCode == http.StatusTooManyRequests`, and an error code check compares `apierr.ErrorCode()` with a constant such as `anthropic.ErrorCodeEnforcedSpendLimitReached`.

**Rust.** Match `CallError::Api(error)`, the pattern for every error response. A status that has an `ApiErrorKind` variant can use a guard like `if error.kind() == ApiErrorKind::RateLimit` for 429. For a status with no variant, compare `error.status()`. The wider guards are `error.is_client_error()` for every 4xx and `error.is_server_error()` for every 5xx, so an arm for one status belongs above them.